**I've been treating citations as optional polish in our legal summaries. And if we do need them, doesn't that rule out an LLM?**

Both assumptions need revising. In legal summaries, proper attribution and citation are crucial: they establish credibility and keep the work in compliance with legal standards. A need for precise citations also points toward Claude, since it's one of the key indicators for employing an LLM such as Claude to summarize legal documents. You can prompt Claude to supply accurate citations for all of the legal points it references. Legal professionals then have an easier time reviewing the summarized information and verifying it.